One week of Claude Code activity can be laid out in seven parts: an executive summary, usage metrics, metrics from the Linear integration, a cost analysis, actionable insights, recommendations and a distribution of session durations. The charts accompanying those parts are Mermaid blocks of the `pie`, `bar`, `graph TD` and `gantt` kinds. This is the layout of the sample Claude Code Productivity Report for June 1 to June 7, 2025, kept as `sample-report-output.md` in Anthropic's `claude-code-monitoring-guide` repository on GitHub.